**Putting a Console prototype under code review**

An agent prototyped in the Claude Console can later live in your repository and change through pull requests, but only if `ant apply` (`ant` CLI 1.30.0 or later) updates the original agent instead of making another. That requires a `claude-lock.json`, the file that ties each resource file to an existing Claude API resource. Retyping the configuration by hand gives you no such link and yields a duplicate. Get the files and their lockfile together by downloading the agent with the Console's **Export as code** option, then apply that download.